`claude_code.retention_sweep` is an OpenTelemetry (OTel) event that Claude Code logs one time for each run of its retention cleanup sweep. That sweep removes session transcripts and other application data that are older than the number of days in the `cleanupPeriodDays` setting. The event's `event.name` attribute is `"retention_sweep"`. It needs Claude Code v2.1.227 or later. As with all of Claude Code's OTel events, it is delivered only to the telemetry backend that you have configured.